Claude Code deletes sessions after 30 days by default, and archived sessions are included in that deletion. A session is a saved conversation with Claude. For users of the Claude Code VS Code extension, this means that an older conversation missing from Session history and from the sessions list may be gone, not merely hidden or archived.